**One file, two paths, on a Windows workstation**

Henrik builds game levels on Windows. The `assets` folder in his project is a directory junction that leads to `D:\archive`, and he can't tell whether Claude Code judges a read by the name inside the project or by the location on the other drive.

Claude Code's permission check looks at both. When a file path Claude requests goes through a symlink, the check covers the path Claude requested and the file it resolves to. This holds for symbolic links on macOS, Linux, and Windows, and for directory junctions on Windows.

An allow rule applies only when both paths match, and a deny rule applies when either does. To keep Claude out of the archive, Henrik can deny its real location. Windows paths are normalized to POSIX form before matching, so the rule is:

```text
Read(//d/archive/**)
```